Marta writes Go services in the Zed editor and uses Claude Code in its terminal. She ran the setup command to get a Shift+Enter binding, and instead of a success message she was told her keybindings file had been left alone.

That is how Claude Code's `/terminal-setup` behaves in Zed when it can't complete the update to `keymap.json`: the file stays exactly as it was. The message names the cause on its first line, gives the path to the keymap, and includes the block to add by hand:

```text
Couldn't update your Zed keymap, so it was left unchanged.
To add the binding yourself, add this block to the keymap array in <path to keymap.json>:
{ "context": "Terminal", "bindings": { "shift-enter": ["terminal::SendText", "\u001b\r"] } }
```

Marta opens `keymap.json` at the path the message names and copies that block into the file's top-level array.